On Friday, an agent helping Samir with a schema change decided to "improve" the migration command by adding a flag of its own. Nothing broke that time, but as the team's database administrator he doesn't want creativity anywhere near that script.

An Agent Skill should be prescriptive in three circumstances: the operation is fragile, consistency matters, or a specific sequence must be followed. Samir's migration qualifies, so the relevant part of his `SKILL.md` instruction file gives the literal command and forbids changes:

````markdown
## Database migration

Run exactly this sequence:

```bash
python scripts/migrate.py --verify --backup
```

Do not modify the command or add additional flags.
````

Other parts of the same skill can stay looser if those tasks tolerate variation.